A startup founder is about to sublet office space. The loose summary she got of the agreement mixes rent, insurance and penalties together, and she cannot tell which clauses deserve her attention.

Guided summarization, from the Claude Cookbook guide "Summarization with Claude" (August 2024), means listing in the prompt the categories that the summary must cover. The guide reports that this makes it easier to parse out the most relevant sections of a legal document and to understand the implications of specific line items and important clauses. In its example, `claude-sonnet-5-5` was called through the Messages API on a sublease, and the notable-clauses category collected holdover rent at twice the monthly rate, a confession of judgment provision and a jury trial waiver. The dates category showed a 5-day grace period for late payments. She asks for parties, subject matter, key terms, dates and notable clauses as separate categories.